On macOS, the Claude Desktop on 3P error "The OS identity broker is unavailable" calls for two checks on the affected Mac. First, confirm that the Intune Company Portal app is installed. Second, confirm that the Microsoft Enterprise SSO configuration profile is deployed to the device. The OS identity broker is the operating system's Microsoft sign-in component, which shows the account picker and issues the Microsoft Entra ID token. On a Mac, Company Portal and the Microsoft Enterprise SSO plug-in provide it together, so the troubleshooting covers both pieces.